Omar plans conferences, and he keeps a pinned note in `#venue-planning` that he pastes into every request to Claude: the caterer's cutoff is Thursday, and room counts go in metric. He is tired of repeating it.

Claude Tag's channel memory removes the pasting. Channel memory holds facts Claude retains while working in a channel, both facts people told it to remember and notes it writes itself. Omar can tell Claude in that channel to remember the cutoff and the units.

Each channel keeps its own entries, so what is saved in the memory of `#venue-planning` stays with that channel. For a fact useful across the Slack workspace there are workspace notes. Claude can save these from a public channel, and it reads them in every channel in the workspace.